**If a self-hosted Claude Managed Agents setting is in both the YAML file and an environment variable, which wins?**

The environment variable wins. The order is variable first, then the settings file, then the built-in default.

Take the listening address. Its key is `server.addr`, its variable is `CMA_SERVER__ADDR`, and its default is `127.0.0.1:8400`. With nothing set, the server uses the default. Put `server.addr` in the file and that value replaces the default. Set `CMA_SERVER__ADDR` too, and the variable's value replaces the file's.

Every setting has a key, but only most have a variable, so some can't be overridden this way. On Docker Compose, don't set a variable for a setting that belongs in the file unless the documentation says to.